Scheduled posts and draft posts can have different authoritative homes in Anthropic's Small Business plugin. Anything still being drafted is tracked in the content calendar, while anything already scheduled is tracked elsewhere, provided the owner has the right connector in place. That connector is HubSpot: under the social-content-engine skill, a connected HubSpot account's staged queue serves as the system of record for scheduled content.